**New to this. A vendor hosts our login page. What access and pieces do I need before building sign-up with Claude for our connector?**

Vendor hosting is fine as long as you control both the authorization endpoint and the login page. For this beta feature, where people register for your application with their Claude account while adding your connector, you also need:

* The Admin role in a Claude Console organization.
* A homepage on a domain that you can prove you control.
* A permission screen. This is the page on your side where a person lets an OAuth client, such as Claude, access their account with you.

These come on top of other prerequisites, such as a Verified connector listing and a test server.